An IT administrator at a public university reads that Claude usage is doubled over the holidays, yet staff on the school's Enterprise plan report that their usage bars fill at the normal pace.

That is the expected result. Claude's Holiday 2026 usage promotion, which runs from December 21, 2026 to January 3, 2027, does not include Enterprise plans for government agencies, public schools or public universities. It also leaves out Free plans, usage-based Enterprise plans and HIPAA-enabled Enterprise organizations.

A separate case applies to people on a plan that normally qualifies, such as Pro, Max, Ultra, Team or other seat-based Enterprise plans. Anthropic may leave out accounts flagged for possible abuse. Anyone who thinks Anthropic got it wrong can contact Support at https://support.claude.com/en/articles/9015913-how-to-get-support.